**I learn better by watching than reading. Is there a video course for Claude Code prompting, and do I have to pay for it?**

There is one, and it's free. Claude Code in Action is a course on Claude Academy (academy.claude.com), found at https://academy.claude.com/courses/claude-code-in-action.

The course gives video walkthroughs of the patterns behind the Claude Code prompt library, which is Anthropic's page of copy-paste prompts tagged by task and role. The library's prompts are starting points rather than scripts, and recognizing the patterns they share is what helps you adapt one to your own task. You can watch the walkthroughs, then copy a prompt from the library and replace its file names and numbers with your own.